**Questions and Answers on Descrybe Legal Engine**

*What is it?*
Descrybe Legal Engine is a plugin that appears in the Claude marketplace. Through its Descrybe Connector, Claude gains access to legal research tools for working with primary law.

*Which country's law does it concern?*
The tagline on the listing names U.S. law: "Ground your work in clean, structured U.S. primary law."

*Does it cover anything besides cases?*
Yes. The listing says that the connector can search statutes and regulations in addition to case law. One of its tools is `search_laws_and_rules`.

*Can it check a quotation?*
According to the listing, the connector can "verify quoted language against known cases", and it includes a tool called `verify_quote`. The comparison described is against known cases.

*How many tools are listed, and what are they called?*
There are 13. In the order that the listing gives them, they are:

1. `analyze_legal_question`
2. `search_cases_by_concept`
3. `search_case_text`
4. `find_case_from_reference`
5. `extract_case_references`
6. `get_case_details`
7. `get_case_pdf`
8. `get_case_passages`
9. `get_case_summary`
10. `search_laws_and_rules`
11. `check_case_status`
12. `find_cases_that_cite`
13. `verify_quote`

*Where do the statute search and the quote check sit in that list?*
The tool `search_laws_and_rules` is tenth, following the four tools whose names start with "get". The tool `verify_quote` is thirteenth and closes the list.